# Planning note: raising effort for one hard turn without losing the prompt cache

Picture a research conversation with a long cached prompt. Most turns are quick lookups, but one asks for a difficult synthesis. In the Claude Messages API, effort (how many tokens Claude spends on a response) normally goes in the request's `output_config.effort`. Several models also accept a per-message `output_config`, which changes the level mid-conversation while the prompt cache is preserved.

## Step 1: confirm model and platform

- Claude Fable 5.1 and Claude Opus 5.5 support per-message effort.
- Claude Opus 5, Claude Sonnet 5.6, and Claude Haiku 5.5 support it on supported platforms, so verify yours before depending on it.

## Step 2: look at the `thinking` field

Two of these models let you disable thinking in some cases, and on both that choice blocks effort changes.

- **Claude Haiku 5.5:** when `thinking: {"type": "disabled"}` is set, a per-message `output_config.effort` at a different level returns a 400 error. Varying effort turn by turn requires adaptive thinking.
- **Claude Opus 5:** disabled thinking returns a 400 error alongside a per-message effort change. It also fails at `xhigh` or `max`, even with no change of level. Omit the field (`Thinking` in C# and Go) or send `thinking: {"type": "adaptive"}`.

Claude Sonnet 5.6 presents no such choice. Its adaptive thinking is always on, and effort is the main way to set how much it thinks and what each request costs.

## Step 3: decide before the conversation begins

If any turn might need a different level, run Claude Haiku 5.5 or Claude Opus 5 with adaptive thinking from the first request.